**Q: I sort my hillclimb variants by score, best on top, before writing `state.json`. Order is just cosmetic in there, right?**

No, order carries meaning. Arrays in hillclimb's `state.json` (state schema v2) preserve their order, and the required `variants` array, typed `Variant[]`, must list the baseline first. A sort by score that moves your baseline out of the first slot breaks that rule.

Keep the baseline at index zero and place the other variants after it:

```json
"variants": [
  { "id": "baseline" },
  { "id": "v1" }
]
```

If your aim is to call out the winner, the optional `summary` object has a `best_variant` field that takes a variant id, so you can name it without reordering the array.